A junior product manager at a fintech company opens his report to leadership with a count of meetings held and tickets closed, and ends it with "support needed." Nobody replies. The stakeholder-update skill in Anthropic's Product Management plugin addresses both habits in its tips for executive updates. It advises leading "with the conclusion, not the journey," because executives want "we shipped X and it moved Y metric" and not "we had 14 standups and resolved 23 tickets." It also says that asks must be specific, contrasting "Decision on X by Friday" with "support needed." Following these tips, he would replace the activity counts with what shipped and which metric moved, then rewrite the closing line to name the decision he needs and the day he needs it.